# How to restart a deferring self-hosted runner by hand

These steps are for a Claude Code self-hosted runner started with `--defer-shutdown-max-min <n>`, which requires Claude Code v2.1.238 or later. Self-hosted environments are in public beta on Team and Enterprise plans. A *drain* is the runner's graceful shutdown, which ends by running the `post-session` lifecycle hook.

1. **Send one `SIGTERM`.** This starts the `n`-minute countdown.

2. **Wait for the runner to empty.** It exits with status 0 the moment its last session is gone, whichever stage it is in, so it may finish well before the countdown ends.

3. **Expect releases when the countdown ends.** All sessions still on the runner are released, active and idle alike. For a session that is mid-turn, the runner holds off until the turn completes and allows the turn's background tasks up to another 60 seconds. Tell users that a released session comes back on a fresh runner with their next message.

4. **Send a second signal only to cut the wait short.** During the `n` minutes, or during the post-release grace that follows them, a second signal begins the drain immediately.

5. **Read the log before signalling again.** At the start of the drain the runner logs the number of `post-session` hooks still running, which shows whether the drain is quiet or a snapshot is in progress. It logs the same count on a forced exit.

6. **Avoid signalling a draining runner.** A `SIGTERM` at that point force-exits the runner on the spot, and the remaining drain steps are skipped.

Check the runner's flags before you begin. On a runner without `--defer-shutdown-max-min`, the first `SIGTERM` already starts the drain, so the second one is the forced exit.